Redacta's coverage goes beyond patient identifiers. The Claude marketplace plugin also replaces general personally identifiable information (PII) with labelled tokens, and its listing gives four examples of this wider category: URLs, IP addresses, payment cards and account numbers. These are handled in addition to items such as NHS numbers, names and dates of birth.